**Q: A developer sent me a screenshot from Claude Desktop's Code tab saying our policy "isn't fully applied." It mentions the sandbox but no folder paths, and her Claude tab shows nothing. What am I looking at?**

That is the on-device policy message in Claude Desktop 5.1231.0 or later. It appears in a Code session when Claude Code's managed settings replace your policy and lack one of its limits. It begins `Your organization's policy isn't fully applied on this computer` and names the missing limits, for example `sandbox.enabled: true`. The message leaves out some values, such as folders, commands, and addresses, so look those up in your configuration. The quiet Claude tab is expected, because sessions there show no message even when a limit is missing.